The next-tier-up-at-low probe is a single eval run of the Claude model one tier above the current one, set to low effort. It closes a blind spot in bottom-up cost sweeps. A sweep that finds quality fine but cost high at a lower tier has no reason to escalate, so a cheaper and better model and effort pairing one tier up is never tested. The probe makes sure that pairing gets measured.